# Five mistaken assumptions about HIPAA readiness for the Claude API

HIPAA readiness lets an organization with a signed Business Associate Agreement (BAA) process protected health information (PHI) through eligible Claude API features. These beliefs about it are wrong.

**"A paid Claude subscription is covered too."** The consumer plans are excluded, and that includes the paid ones: Claude Free, Pro, Max, and Ultra all sit outside HIPAA readiness.

**"Developers can put PHI into Claude Code because the organization is HIPAA-enabled."** Claude Code is not covered under HIPAA readiness.

**"Enterprise Frontier Safeguards is a suitable home for patient data."** Enterprise Frontier Safeguards (EFS) is a separate data handling arrangement, and EFS ZDR is in beta. EFS is neither HIPAA-eligible nor covered under the BAA. Do not send PHI to any workspace that uses EFS.

**"Every field in the account is expected to hold PHI."** Under the BAA, four kinds of data are not expected to contain it: support tickets, billing data, workspace names, and user information such as name, email, and phone number.

**"Accepting the BAA in the Claude Console is one instant, reversible click."** Executing the standard BAA takes several steps. The admin downloads the Business Associate Agreement and the HIPAA Implementation Guide, with each step becoming available after the previous document is downloaded. The agreement is then accepted by an authorized legal representative of the organization. Enablement is bound to the precise BAA version downloaded, the controls may need up to an hour to take effect, and the resulting configuration is permanent, with no way for an administrator to switch it off.